**Clearing dead IDs from a transcript backlog**

A robotics startup paused its transcript exporter for a long stretch. On restart, many queued IDs for sessions run on engineers' workstations fail with 404 and `Local session not found.` The developer has to decide which ones to keep.

The Compliance API's list of local sessions, meaning sessions that run on users' machines, gives the test:

```text
GET /v1/compliance/apps/sessions/local
```

Confirm each failing ID against this list. If a session no longer appears, its content has aged past retention, or the session is otherwise no longer in an organization the key can read. Either way its transcript is not retrievable, and the ID should be removed from the queue.

If the list call itself returns `Local sessions are not available.`, the case is different, and the queued IDs should stay.